# What the Claude Tag API controls: behavior, tool access and a record of changes

Slack teams that use Claude Tag mention Claude in a channel and get an answer in the thread. As channels multiply, configuring each by hand stops being practical, and the Claude Tag API lets an organization's systems do the work. It is a beta API, and Claude Enterprise organizations alone have access to it.

Its first job concerns behavior. Claude Tag settings exist at three levels: the organization's Slack defaults in claude.ai, each workspace, and each channel. The API changes how Claude behaves in a given workspace or channel. Each setting has its own inheritance rule, so a channel can turn Claude on while its workspace keeps Claude off, and a channel's instructions add to those of its workspace.

The second job is auditing. Inheritance means that a value in effect may have been set at another level, so the API shows both which settings apply and where each one comes from. Reading calls for an Enterprise Admin API key with the `read:claude_tag` scope, and making changes also calls for `write:claude_tag`.

Tool access is the third job, and Claude Tag Bundles are its mechanism. A Bundle is a named set of access to the organization's tools, attached to a workspace or a channel. A team that wants a script to give each new project channel its tools attaches a Bundle to that channel. Edits to a Bundle are checked against the Bundle rules and limits, which determine whether the API accepts the change or refuses it.

Changes made through the API also leave a trail, because they record events in the Activity Feed.